Two developers sit side by side, both on Windows with Git Bash installed. Lin signs in with a claude.ai account and sees Claude Code use PowerShell, though she would prefer it didn't. Omar connects through Amazon Bedrock and wants PowerShell but doesn't have it.

One variable, `CLAUDE_CODE_USE_POWERSHELL_TOOL`, serves both. On Windows with Git Bash, the PowerShell tool is on by default for claude.ai and Console accounts, so Lin turns it off with `0`:

```powershell
$env:CLAUDE_CODE_USE_POWERSHELL_TOOL = "0"
claude
```

In Amazon Bedrock, Google Cloud's Agent Platform, and Microsoft Foundry sessions with Git Bash, the tool needs to be enabled explicitly, so Omar sets `1`:

```powershell
$env:CLAUDE_CODE_USE_POWERSHELL_TOOL = "1"
claude
```